**Does `ant files upload` need an `@` before the path?**

*With Anthropic's `ant` CLI I keep seeing `"@./something"` for files. Same for uploads?*

No `@` is needed there. Flags that natively take a file path accept a bare path, and `--file` on `files upload` is one of them:

```sh
ant files upload --file ./report.pdf
```

The `@` form solves a different problem. It is for stdin bodies and structured flag values, where a string would otherwise be sent as ordinary data. The leading `@` tells `ant` to replace that string with the file's contents. A flag like `--file` already expects a path, so you give it the path directly.